**Four mistaken assumptions about steering a Managed Agents session**

Developers who drive Claude Managed Agents sessions (beta API) from a chat interface often bring expectations that don't match the events API.

**"Rapid messages need to be merged on my side."** They don't. A chat bridge can open the stream and send each follow-up to the same session as it arrives, for example "Summarize the README", then "Actually also check the CONTRIBUTING guide", then "And compare the two". The agent processes them in order and responds to the set as a coherent turn. The limits are a session at `budget_reached` or `requires_action`, where only settle events are accepted (with async tools, the latter usually accepts a `user.message`).

**"Stopping the agent takes a message that says stop."** A dedicated event type exists for it. In the TypeScript SDK:

```ts
await client.beta.sessions.events.send(sessionId, {
  events: [{ type: 'user.interrupt' }],
});
```

While the session is paused at its budget, this event is accepted and ignored.

**"The agent reads the interrupt and understands what I want."** The interrupt never reaches the agent as a message. The agent simply halts partway through its task. New instructions have to arrive in a follow-up `user` event.

**"The stop reason will tell me the turn was cut short."** An interrupted turn reports `stop_reason: end_turn`, exactly like a turn that completed naturally, and no interruption-specific value exists. A drain loop, meaning code that reads events until the turn ends, cannot separate the two cases by `stop_reason` alone. Set a flag when the interrupt is sent and consult it when the turn ends.